Late on a Friday, Felipe added a line to a YAML file, restarted a service and reached for his coat. A teammate stopped him, because several long Claude Code jobs were still going on the company's runners and nobody had confirmed that the service came back.

The service was the self-hosted Agent Proxy, and the file was its secrets file, which says where each credential value is kept. If that file doesn't parse, the proxy doesn't start, and a long outage can end running runners. The check therefore belongs right after the restart: `/readyz` must answer 200. In Kubernetes, wait for the rollout first and then check.

If the proxy doesn't start, Felipe looks for a `secret config:` line in its log, fixes the file, and restarts the proxy again.